Kenji manages endpoints for an engineering company. He has been asked to stop employees from launching a task in Claude Desktop that goes on to operate their browser, and he would rather handle it in configuration than flip the switch that turns the extension off for everyone.

The desktop-to-browser option appears for users who have both Claude Desktop and Claude in Chrome, the extension that lets Claude read, click, and navigate websites. An organization has two ways to disable that option for its members. One is for an Owner to toggle the extension off entirely in Organization settings > Claude in Chrome. The other, which suits Kenji, is to edit the organization's Enterprise configuration and disable `isLocalDevMcpEnabled`.

The Help Center article on Enterprise configuration is the reference for making that edit.